Stable on seven platforms is the status of Claude's ability to issue multiple tool calls in a single turn. Amazon Bedrock and Amazon Bedrock (bedrock-runtime) count as two of them, and Claude Platform on AWS is a third. Claude Models on Google Cloud contributes two more, one Anthropic managed and one Google managed. Microsoft Foundry and the Claude API itself complete the list. The capability is called parallel tool use.